A newly promoted finance director at a hotel chain has two meetings this week. The board wants to judge the year's performance and discuss bonuses, and the operations team wants to know what is starting to go wrong. She wonders whether both groups should see results measured against the same yardstick.

According to the variance-analysis skill in Anthropic's finance plugin, each purpose has its own comparison. Actual vs Budget suits annual performance measurement, compensation decisions and board reporting. The budget is set at the beginning of the year and is typically not changed. Actual vs Forecast suits operational management and identifying emerging issues. The forecast is updated periodically, monthly or quarterly, to reflect current expectations.

She would therefore bring the budget comparison to the board and the forecast comparison to operations. The skill does not provide financial advice, and it calls for review by qualified financial professionals before use in reporting.